**Session runtime after the agent stops**

Session runtime doesn't necessarily end when a refusal or an error stops the agent. In Claude Managed Agents (beta) with async tools, the agent makes its tool calls from short scripts that it writes, and these can stay open after the stop. Runtime then accrues for as long as the open scripts work. It can also accrue during periods in which the server has paused the scripts.